Counsel who own many matters need both a portfolio-wide list and room for the detail of each case. The Litigation Counsel Plugin, published as `litigation-legal` in Anthropic's claude-for-legal repository on GitHub, meets these needs with two layers of data. A ledger file called `_log.yaml` forms one layer, and a separate `[slug]/` folder for every matter forms the other, where the slug is the matter's short name. Both layers live inside the plugin's `matters/` folder.